On-demand compaction is a preventive step, not a recovery tool. This Claude API beta (header `compact-2026-09-04`) summarizes the messages in a request that carries the `compaction` parameter, and those messages must still fit the model's context window. A conversation that has already outgrown the window no longer meets that requirement. Pick a token threshold near the application's real input budget and request the summary when the conversation passes it, before the window is exceeded.